**Q: Which arguments does a streaming request take in Ruby?**

*Hi! Second week of Ruby for me. I've seen a colon in front of the model name in some Claude API code, and I can't tell whether it's a typo. What does a complete streaming call look like?*

The colon is intentional: it makes the model name a Ruby symbol, with quotes because the name contains hyphens. In the Anthropic Ruby SDK, you create a stream by passing the usual message parameters to `client.messages.stream`:

```ruby
stream = client.messages.stream(
  model: :"claude-opus-5-6",
  max_tokens: 64000,
  messages: [{ role: "user", content: "Write a haiku" }]
)
```

This request names the model as the symbol `:"claude-opus-5-6"`, sets `max_tokens` to 64000 and sends one user message. No `stream: true` argument is involved, because the method itself does the streaming.